**Keeping Opus 4.6 for fast mode, and other 2.1.142 behavior**

"use a command-type hook instead" is the error Claude Code 2.1.142 began giving when a prompt-type or agent-type hook is configured for `Setup`, `SubagentStart` or `SessionStart`. A plugin lacking a `skills/` subdirectory but holding `SKILL.md` at its root appears as a skill from that version.

Users who wanted to stay on Opus 4.6 after 2.1.142 moved the fast mode default to Opus 4.7 were given an override:

```bash
CLAUDE_CODE_OPUS_4_6_FAST_MODE_OVERRIDE=1
```